To get a demo going quickly, an intern named Arjun typed the team's Anthropic key straight into the pipeline file and is ready to push. His mentor stops him before the commit.

With Claude Code for GitLab CI/CD, a beta integration maintained by GitLab, API keys and cloud credentials must never be committed to the repository. They always go into GitLab CI/CD variables. For the Claude API, Arjun opens **Settings** → **CI/CD** → **Variables** and adds `ANTHROPIC_API_KEY` as a masked variable, marking it protected if needed.

Where possible, teams should use provider-specific OIDC so that no long-lived key exists at all. On Amazon Bedrock the job assumes an IAM role through OIDC, and on Google Cloud's Agent Platform it uses Workload Identity Federation. Neither of those providers uses `ANTHROPIC_API_KEY`. Arjun deletes the key from `.gitlab-ci.yml` before he pushes.